**Too many tools and too much data at once**

Ingrid is building a general-purpose office agent connected to dozens of Model Context Protocol (MCP) servers. Tool definitions fill much of the context window before the user has typed anything, and large results fill the rest whenever tasks chain several tools.

Two MCP client patterns address this, and they work well together. Progressive discovery defers loading tool definitions: the host gives the model a lightweight `search_tools` meta-tool and loads full definitions only as needed. Programmatic tool calling has the model write code that runs in a sandbox, which Ingrid's host must implement, with only the final result returning.

Combined, the model uses discovery tools to identify the tools it needs, loads their schemas, and writes a single script that calls multiple tools in one execution pass. This minimizes the token cost of both tool definitions and tool results, leaving the context for reasoning.